The `ExternalKey` object is what the Claude API's Create External Key endpoint (`POST /v1/organizations/external_keys`) returns with HTTP 200. It describes an external key config, a KMS key registered to your organization. Its `type` is `"external_key"`, and it also holds `id`, `attachment`, `created_at`, `display_name`, `geo`, `provider_config`, `updated_at` and `user_profile_id`. The `id` is a tagged ID prefixed `ekey_`, for example `ekey_01SDCCSbTxrXDpWc1phhtcfK`, or, on Claude Platform on AWS, an AWS KMS key's ARN.